Grants that Keycloak accepted until now will fail if a self-hosted Claude Managed Agents deployment begins sending a different value in either of two fields, and they keep failing until the realm is edited to match. The Keycloak administrator should therefore hear from the deployment's operator ahead of an upgrade. The fix depends on which part of the workload authorization grant changed: update the users' identity provider links for a new `sub`, or the client profile for a new `platform`.